# Rollout checklist: Claude Science compute in a HIPAA organization

An Owner of an organization with HIPAA compliance enabled can allow Claude Science code in two places outside the cloud: a virtual machine on a member's Mac or Windows PC, and a server or cluster connected over SSH. Remote control is not an option.

**Warning:** Claude Science is not HIPAA eligible, and your Business Associate Agreement (BAA) does not cover it. That includes code Claude runs on members' computers and on SSH machines. You must keep protected health information (PHI) out of Claude Science.

Once Claude Science is set up, work through this list:

- [ ] In **Organization settings > Claude Science**, turn on **Members' computers** and accept the notice. SSH depends on it as well, even for shell commands.
- [ ] On that page, decide on **SSH**. Shell commands over SSH have no sandbox. The setting begins off unless it is already on for the standalone app.
- [ ] Before granting Claude Code access, which members need to add an SSH machine, ask those who lack it to copy needed work out of their Cowork task folders. Afterwards their computers can permanently delete Cowork tasks that have been inactive for more than 30 days, by default.
- [ ] For SSH, turn on **Desktop** in **Organization settings > Claude Code**.
- [ ] Turn on **Computer access** in **Organization settings > Capabilities** so members can use **Add compute** and reach SSH machines from the web or a phone. Leaving it off does not block SSH in the desktop app. Both **Desktop** and **Computer access** apply outside Claude Science too.
- [ ] With custom roles, give **Local code execution** to roles that need it, plus **Claude Code** and **Computer access** for roles that use **Add compute**.